An online furniture retailer rewrites its product descriptions with a job that starts one agent for each listing. On the company's self-hosted Claude Managed Agents server, a trial with 300 listings finishes, but the full job with 1,500 listings ends in an error.

The job is a dynamic workflow run, a run that starts multiple agents, and it has passed `workflows.max_agents_per_run` (environment variable `CMA_WORKFLOWS__MAX_AGENTS_PER_RUN`). This setting is the total number of agents that one run can start, and it defaults to `1000`. A run that requests more ends in an error.

The allowed range starts at `1`, and the ceiling depends on the server's store. With `store.backend: postgres` the maximum is `10000`, and with `memory` it is `2000`. A value of `1500` or higher in the YAML settings file covers this catalog on either store. A 5,000-agent run would need `postgres`.